**Q:** pr-test-analyzer rated one of my test gaps a 10. I read that as "this is the worst kind, write the test." Correct?

**A:** That reading is right. The `pr-test-analyzer` agent, which reviews test coverage in Anthropic's PR Review Toolkit plugin, rates the test gaps it finds on a scale of 1-10. The plugin's README defines the top of that scale as "10 = critical, must add", so a gap rated 10 is critical and the missing test has to be added. Other agents in the same plugin score differently. The `code-reviewer` agent, for example, scores issues from 0 to 100, so check which agent produced a number before interpreting it.